**Bad result in Claude Code: switch models first?**

*Whenever Claude Code disappoints me, I move to a bigger model right away. Isn't that the standard fix?*

Try effort first, and change the model only if more effort did not solve the problem. Effort is the setting for how hard the model works. Ask yourself whether the model didn't know enough or didn't try hard enough. If it had the knowledge but tried too little, adjust effort. A model that had the knowledge but worked too hard also has an effort problem. When changing effort isn't fixing things and you are not already on the most capable model, that points to the model you picked lacking the knowledge or capability for the task.